Brand name, assistant name, and voice are three things the developer sets when adapting the Claude for commerce reference by hand. Setting them is one step of manual adaptation. The other steps are implementing the shopping or merchant backend interface over your services and switching off missing systems with the configuration flags. Claude for commerce is an open-source blueprint to fork and adapt, not a supported product or hosted service.